**Pull request: pin `system` and `tools` per conversation**

*Problem.* Our Python service builds `system` and `tools` from the deployed code on each Claude API request. We use Claude Opus 5.5, a model with preserved thinking, so a release that touches either value changes conversations already under way. Their thinking can become invalid, fail the prefix check and produce 400 errors.

*Change.* After each successful request we store the values sent, and a resume replays them:

```python
def build_request(convo, new_message):
    return {
        "system": convo.last_ok_system,
        "tools": convo.last_ok_tools,
        "messages": convo.messages + [new_message],
    }
```

A resumed conversation is an ordinary next request whose `system`, `tools` and earlier `messages` equal what was stored. Forks reuse this path, with the branch instruction in the first new user message or in a system message after it.

*Why the last successful version.* The newest thinking was produced after it, and an earlier version would invalidate that thinking. This PR is our append-only fix, and such a fix can itself count as a change, so running conversations keep the values from their last successful request.

*New conversations* take the updated `system` and `tools`.

*Safety exception.* When a release removes a tool or changes an instruction for safety, running conversations receive it by appending a system message, holding either a `tool_removal` block (beta header required) or the instruction. In a tool loop the order is: the `assistant` turn with `{"type": "thinking", "thinking": "", "signature": "..."}` and its `tool_use`, the `user` message whose `tool_result` has the matching `tool_use_id`, then the `role: "system"` message. A system message does not guarantee that Claude complies, so limits stay enforced in the tool-running code.